**Q: My agent sometimes heads down the wrong path on hard tasks. The only fix I know is restarting the whole job on a stronger Claude model. Is there something in between?**

Look at the advisor tool on Claude Platform. It involves two roles. The executor is a faster model that carries out the task, and the advisor is a more capable model that the executor can consult. That consultation happens mid-generation, while the executor is still producing its response. The advisor supplies either a plan or a course correction, and a course correction is what your drifting agent needs. The faster model keeps the executor role and draws on the more capable model for guidance.